Intuit Mailchimp, a Claude marketplace plugin for creating marketing campaigns, relies on a Mailchimp account at the sending stage. When a campaign is ready to send, the user either connects a Mailchimp account or creates one. The plugin's listing gives the purpose of this step as importing the user's assets and reaching their audience.